# The version a running Claude conversation belongs to

Under preserved thinking on the Claude API, each `thinking` block carries a `signature` that records the conversation in which the block was produced. When a harness replays the block, the *prefix check* tests whether the conversation before it is unchanged. A conversation in progress is therefore tied to one particular version of its inputs.

Three inputs stay as last sent for the thinking to remain valid: `system`, `tools` and the opening message. The reference point for `system` and `tools` is the last successful request. Suppose a conversation began on version 1 of a prompt and its most recent successful request carried version 2. Its newest thinking was produced after version 2, so restoring version 1 makes that thinking invalid.

A release that alters `system` or `tools` alters every conversation still open. The new content belongs in new conversations, and running ones continue with what they last sent successfully. A release whose whole purpose is to make the harness append-only follows the same rule, because that fix can itself be a change in conversations already under way.

Some changes do cross into running conversations:

- Safety changes, meaning a tool removed or an instruction changed for safety, arrive as appended content.
- A secret, injected text or personal data that must be deleted is removed from `system` and `tools`, and all of the conversation's thinking blocks are deleted with it.
- Moving a file out of the opening message or out of `system` is the exception to freezing those inputs. It is an edit that invalidates all earlier thinking (observed on the Claude API on 2026-12-16 as a 400 with `prefix_mismatch_behavior` set to `"error"`).